**Timeline: How Claude Reached Clay's Platform**

Clay is an AI-powered outreach platform for RevOps (revenue operations) and growth teams. The stages below follow Anthropic's case study of the company.

**Before the integration.** Clay's platform lets each user pick a preferred AI model, and its community of AI enthusiasts pressed for Claude to be among the options. Software Engineer Adam Eldefrawy said, "Users were begging us to implement Claude." Yash Tekriwal, Head of Education, added, "Hundreds of customers asked us when we were going to add the models."

**During the build.** Software engineer Maggie Williams described the work of integrating Claude into Clay's product suite as straightforward. She noted that Anthropic's error messaging was helpful while debugging during the implementation. Speaking of Claude generally, she said its "creative ability and speed outperform a lot of the other models we're looking at."

**April.** Clay added Claude to its platform, and adoption was high from the start.

**The first weeks.** Within weeks of the addition, Claude 3 Haiku had become a top-choice model for Clay customers. They chose it for three jobs: identifying leads, enriching data and generating highly personalized sales messaging.

**Afterward.** Usage did not fall back from its early level. The case study reported that adoption had steadily increased since the April addition.